Claude for Word was announced as available in beta on Team and Enterprise plans in a note dated April 10, 2026. Anthropic added the note as an update to its article "Advancing Claude for Excel and PowerPoint," which otherwise dealt with the Excel and PowerPoint add-ins. The update read: "Claude for Word beta now available on Team and Enterprise plans."